**`VIDEO_SDK_TOKEN`**

`VIDEO_SDK_TOKEN` appears under "Runtime-only values" in the Video SDK Unity reference of the Zoom Plugin, a partner-built Claude plugin in anthropics/knowledge-work-plugins. The guidance states that it "should be short-lived and backend-generated." It is listed separately from the table of five environment variables, which includes `VIDEO_SDK_TOKEN_ENDPOINT`, the URL that the Unity app uses to fetch its token.